**Deciding when the work counts as finished**

Elena, a QA engineer, ends each prompt to Claude Code with "show me proof that it works." The replies are useful, but her team's policy is that nothing is finished until the type errors are gone and the test suite passes.

Claude Code has two kinds of control over when a task is done. A request for evidence like Elena's, `/goal` and `/code-review` are non-deterministic, meaning Claude decides. Tests, a typecheck, a `Stop` hook and CI are deterministic: they are configured and don't rest on the model's judgment.

Elena can keep asking for evidence and use `/code-review` where Claude's assessment helps. Because her team's policy allows no exceptions, she should back it with the deterministic kind, using the tests and the typecheck as the standard along with a `Stop` hook or CI.